**Finding the files and documents attached to a project with the Compliance API**

To see which files and documents are attached to a given project, a caller of Anthropic's Compliance API sends a GET request to that project's attachments path, putting the project's identifier where `{project_id}` appears:

```
GET /v1/compliance/apps/projects/{project_id}/attachments
```

Anthropic's API reference documents this operation on its Attachments page under the name List project attachments.